**Troubleshooting: files missing from a Claude Files API list response**

The list endpoint of the Claude Files API returns the files you have uploaded. In the Python SDK it is called like this:

```python
import anthropic

client = anthropic.Anthropic()
files = client.files.list()
print(files)
```

**Symptom: only 20 files come back, and older ones are absent.** The endpoint is paginated and sorts newest first, so the oldest uploads land on later pages. One request returns up to `limit` files, and `limit` defaults to 20. You can raise it as high as 1,000. To continue past the first page, take the `next_page` cursor from the response and send it as the `page` parameter of the next request. The SDK call returns the first page, and the SDK offers auto-pagination helpers for the rest.

**Symptom: an `ids[]` lookup returns fewer files than requested, with no error.** The `ids[]` query parameter checks a known set of up to 100 file IDs at once. Any ID that doesn't resolve to a file in your workspace is simply omitted from `data`. Comparing the IDs returned with the IDs you sent reveals which ones were dropped.

**Symptom: `next_page` is `null` after an `ids[]` lookup.** This is expected, because such a response is always one page. The omitted IDs are not waiting on a second page.

**Question: can `limit` or `page` be added to an `ids[]` request?** No. The `ids[]` parameter can't be combined with either of them, so choose between paging through all files and checking specific IDs.